**Briefing: the five flags of the alts-brief skill**

Anthropic's Claude for Financial Advisors plugin includes a skill, alts-brief, that readies an advisor for a review of a household's alternative investments ("alts"). Step 4 of the skill raises five flags and describes them as the point of the brief. Three terms recur below: a capital call is a fund's request for committed money, unfunded commitment is the part not yet called, and NAV is net asset value.

- **Cash needed for upcoming calls.** Known or expected near-term calls are set against the household's current cash balance, with the comparison shown. The flag is raised if the calls would draw cash below a reasonable buffer. Lacking a threshold from the advisor, Claude is told to state an assumed buffer as a figure, measure against it and ask for the advisor's threshold in the close.
- **Alts % vs. target.** Alts as a share of household assets under management (AUM) are compared with the target in the investment policy statement (IPS). Meaningful drift counts whether it is above or below. A percentage reported by the platform is preferred to one Claude computes, and the brief notes where the target came from.
- **Concentration.** Any one manager, strategy or vintage year that makes up an outsized share of the alts book is called out.
- **Unfunded concentration.** The brief identifies the fund with the largest share of remaining unfunded commitment. The skill regards it as the likeliest origin of the next call and the fund to watch against cash.
- **Stale as-of data.** Private-fund NAVs typically lag a full quarter, according to the skill. A position whose as-of date is older than ~100 days is flagged, telling the advisor that the number isn't current, which is different from nothing having changed.